**Q: Cora plugin for Claude: read-only, correct?**

That is mistaken. Cora, a plugin in the Claude Marketplace that brings a company's customer operation into Claude, supports taking action in addition to querying data. Its listing names three kinds of action: updating your CRM (customer relationship management system), sending email and Slack messages, and assigning tasks. A user who has asked Claude about an account through Cora can therefore follow up by changing the CRM, messaging a colleague in Slack or assigning someone a task.